# Troubleshooting: a beta-header `400` keeps reaching Claude Code developers through a gateway

**Symptom.** Developers who run Claude Code through an LLM gateway, a proxy in front of the model provider, see a `400` about an `anthropic-beta` header value, although Claude Code can retry without many rejected values.

**The message names no value.** With a bare `invalid beta flag`, Claude Code can only guess which value the upstream refused. It resends the request without a guessed value if the request carried one. When the `400` still gets through, change the gateway so that it names the value. Two forms work:

* The API's `Unexpected value(s)` sentence that lists the value for the `anthropic-beta` header
* `capability_rejected: beta_header:` followed by the value

A gateway that already returns either form needs no change.

**A developer added the value.** If Claude Code doesn't recognize a value that was set through the `ANTHROPIC_BETAS` environment variable, it keeps sending that value on every request, and the `400` repeats. The developer has to remove the entry.

**The value belongs to advisor or tool search.** These capabilities have retries of their own, so the gateway log shows that capability's retry in place of the general retry by name.

**The gateway can't carry pre-release features.** A pre-release capability can have two halves, an `anthropic-beta` value and the body fields that pair with it. If the gateway or its upstream rejects either half and you can't forward both, have developers set `CLAUDE_CODE_DISABLE_EXPERIMENTAL_BETAS=1`. Claude Code then stops sending pre-release capabilities and their paired values. Some `anthropic-beta` values remain, including entries that developers added through `ANTHROPIC_BETAS`.